**Q: I'm new to this. I want to reach a commerce-agents demo API under a hostname other than localhost, and I'd also like to see what's actually sent to the model. Are there settings for those?**

There is one environment variable for each, and the examples in Anthropic's anthropics/commerce-agents repository read both in `demo_common/host.py`.

For the hostname, `DEMO_ALLOWED_HOSTS` takes a comma-separated list of Host values that the API answers to besides `localhost` and `127.0.0.1`. It is unset by default.

Logging is governed by `DEMO_LOG_LEVEL`. Its default, `INFO`, writes one line per model call. `DEBUG` adds each request and response, which is the level of detail you are after:

```bash
DEMO_LOG_LEVEL=DEBUG
```